A yoga instructor typed a description of a class-scheduling app and got a working first version back. It is close, but she needs a waitlist and several changes before students can rely on it, and she does not want to start over.

Bubble, the no-code app development platform, built the Bubble AI Agent for this stage. It is a Claude-powered assistant that helps users refine and extend their apps from within the Bubble editor. The Claude customer case study on Bubble gives the reason: the company's AI app generator could create full working apps from prompts, but generating a complete app in one pass wasn't enough. Users needed to iterate on what the generator produced in order to move past prototypes into real products. The instructor keeps her generated app and asks the agent for the additions.